**The `external_key` response object**

`external_key` is the `type` of the object that the Claude Platform Admin API returns after a customer-managed encryption key (CMEK) is registered as an external key. The object includes the display name and an `id` that begins with `ekey_`. Copy this external key ID, because the validate call and the attach call both need it.

```json
{
  "type": "external_key",
  "id": "ekey_<id>",
  "display_name": "<friendly-name>"
}
```